The `model` parameter of Claude's token counting endpoint (`messages/count_tokens`) decides which tokenizer is applied to the request. You can use this to measure a tokenizer change on your own workload. Count a request with the model you run today, count the identical request with the model you intend to adopt, and compare the two `input_tokens` values. In Python:

```python
client = anthropic.Anthropic()
messages = [{"role": "user", "content": "Hello, Claude"}]

for model in ["claude-opus-4-6", "claude-fable-5-2"]:
    response = client.messages.count_tokens(model=model, messages=messages)
    print(model, response.json())
```